**Breaking usage down by Office app and device**

A desktop support lead surveys staff by email to learn who uses Claude in Excel versus Outlook, and on Mac versus the browser. His company runs Claude for M365 on Microsoft Foundry with a custom OpenTelemetry collector, which already receives these details.

Each user turn has a root span called `agent.query` with these attributes:

- `agent.surface`: `sheet`, `doc`, `slide`, or `mail`
- `agent.vendor`: `m`, for Microsoft
- `agent.selected_model`: the model selected for the session
- `office.platform`: `PC`, `Mac`, `OfficeOnline`, `iOS`, `Android`, or `Universal`
- `office.version`: the Office build number

Counting `agent.query` spans by `agent.surface` and `office.platform` gives turns per app and platform, and `office.version` shows which Office builds are in use. Claude Enterprise organizations and deployments on Amazon Bedrock, Google Cloud Vertex AI, or an LLM gateway can use a custom collector too.